# Code review: a Claude Code launch script for an Alpine container

The pull request adds this script, with a placeholder where the team's model name goes:

```bash
export USE_BUILTIN_RIPGREP=0
export ANTHROPIC_DEFAULT_SONNET_MODEL="<model name>"
claude --mcp-config file1.json file2.json
```

**Line 1.** Setting `USE_BUILTIN_RIPGREP=0` opts out of the built-in ripgrep, which Claude Code began using by default in 1.0.84 (August 18, 2025). Please confirm that the image installs ripgrep. Support for Alpine and musl-based distributions, added in 1.0.73 (August 11, 2025), required a separate ripgrep installation.

**Line 2.** This variable was introduced in 1.0.88 (August 22, 2025) alongside `ANTHROPIC_DEFAULT_OPUS_MODEL`, and the pair controlled the model aliases `opusplan`, `opus` and `sonnet`. The script sets only the Sonnet variable, so say whether leaving out the Opus one is deliberate. For teammates on Bedrock, 1.0.88 also updated the default Sonnet model to Sonnet 4.

**Line 3.** Two file names after one `--mcp-config` flag match the form added in 1.0.73. If one of the MCP servers starts an OAuth authentication flow, that release also made Esc cancel it.

**Minimum version.** As written, the script needs 1.0.88. The description mentions follow-up work with the Claude Code SDK, which would raise the floor for one flag. `--replay-user-messages`, which replayed user messages to stdout, shipped in 1.0.86 (August 22, 2025) with UUIDs for all SDK messages, so 1.0.88 covers it. Partial message streaming through `--include-partial-messages` arrived in 1.0.109 (September 9, 2025).